A junior developer, Sam, is wrapping a Claude API call in a helper function that reports where a federation rule is enabled. He is unsure what arguments the function needs and wonders whether he must supply a workspace as well.

The List Federation Rule Workspaces endpoint has one path parameter: `federation_rule_id`, a string holding the ID of the federation rule. The workspaces are what comes back, not what goes in. Sam's helper takes the rule's ID and places it in the URL:

```
https://api.anthropic.com/v1/organizations/federation_rules/$FEDERATION_RULE_ID/workspaces
```

He sends a `GET` request to that address with an OAuth access token that has the `org:admin` scope, since the endpoint does not accept Admin API keys.